After adjusting colors and fonts by hand in Canva, a bike repair shop owner pastes the identifier of his finished poster into the chat so that Claude can export it. He dropped a character while copying, and Canva reports that no such item exists.

The error here is `DESIGN_NOT_FOUND`. The canva-creator skill in Anthropic's small-business plugin explains in its Canva Connect API reference that this code means the design ID is wrong. Its fix is to re-list the designs and confirm the ID. The reference shows this call for listing designs by name:

```
GET /designs?ownership=any&query={template name}
```

The owner handles the ID himself because generation on Canva Pro and Teams is semi-manual. Claude creates the design shell, the user applies brand-specific edits in Canva, and the user returns the design ID for export. An export request, `POST /exports`, takes that value as `design_id`.